A team that switches a self-hosted Claude Managed Agents server's vault credentials from AWS Secrets Manager to Google Cloud changes three settings. The store type goes from `aws_secrets_manager` to `gcp_secret_manager` in `secret_store.type`. The location changes from an AWS Region to a project ID, so `secret_store.project` takes the place of `secret_store.region`, and each is mandatory for its own store. The text that starts each secret's name changes too: `cma/` fits AWS, which needs a trailing `/`, while Google Cloud needs a trailing `-` or `_`, as in `cma_`. That text is the value of `secret_store.prefix`.